# `admin.pooled_conflict_rule` and `admin.pooled_priority_order`

`admin.pooled_conflict_rule` and `admin.pooled_priority_order` are Claude apps gateway settings that arrived with Claude Code 2.1.319 on November 6, 2026. They concern pooled group budgets, which are budgets shared by a group. For a developer who is a member of several groups, the two settings determine which pooled group budget pays first.